A harness-integrity gate is required in any Claude app eval runner written in another language in place of the claude-api skill's `runner-scaffold.mjs`. The gate is a sha over the runner file plus `_state.json.harness_paths`, and on a mismatch the runner refuses to run until the user re-approves. Such a runner also keeps the scaffold's other properties: `--variant`, `--model` and `--reps` flags, rep-aware filenames with resume, backoff, a per-case wall-clock ceiling and a failure sidecar.